Samir is leaving his job at a marketing firm and tidying up his work logins. He plans to close his Claude account and assumes that this also clears his one-to-one Slack chats with Claude.

On Team and Enterprise plans it doesn't. Claude Tag, the product that runs Claude in Slack, stores data that the organization holds, and deleting an individual account doesn't remove it. Samir's direct-message conversations, the notes Claude kept for them, and his account link (the connection between his Slack and Claude accounts) all stay, although Claude stops responding to him.

To have the link and its tokens removed, he can select **Disconnect** in the Claude app's **Home** tab in Slack before deleting his account. That step leaves the conversations and notes in place. They're deleted with the workspace, for example when an Owner disconnects it.